# Briefing: Wispr Flow for Claude in Four Questions

**What is it?**
Wispr Flow is listed among the plugins in the Claude marketplace, at claude.com/marketplace/plugins/wispr-flow. The listing presents it as an integration that makes a user's Wispr Flow meetings, notes and tasks "native context for Claude," and states that "Wispr Flow brings your meetings into Claude."

**What material does it cover?**
The listing describes the scope as everything the user captures, then names the categories: calendar events, action items, scratchpad notes, recorded meetings and transcripts. It claims that Claude works with these directly once Wispr Flow is connected, so the user does not copy and paste content or switch between tabs. Its instruction to the user is two words long: "Just ask."

**In which situations does the listing expect it to be used?**
Three examples are given. The first is recapping a standup. The second is getting ready for a 1:1 meeting. The third is tracking down a decision that was made three weeks ago. In cases like these, the listing says, Wispr Flow "gives Claude the context to actually help."

**Where does a new user begin?**
For getting started with Wispr Flow itself, the listing points to wisprflow.ai. The marketplace page also has an "Add to Claude" link, which opens in a new tab.